**We had a beta value on our Anthropic org webhook that the API stopped accepting. How do I get out of this, and will editing the list recreate the endpoint?**

Editing the list alone does not recreate anything. In the Anthropic Terraform provider, changing only the `betas` list of an `anthropic_beta_organization_webhook` (the extra values sent in the `anthropic-beta` header) updates the resource in place. When the API has stopped accepting one of those values, correct the list in your configuration and then apply with the refresh step turned off:

```shell
terraform apply -refresh=false
```